**Running a Managed Agent on a recurring schedule without an outside scheduler**

An agent that should do its work on a timetable, with nobody starting it by hand, needs no separate scheduler in Claude Managed Agents. Since about June 2026 the platform has been able to kick off sessions autonomously from a cron schedule. An organization gets up to 1,000 of these schedules and can contact support for more. The object that holds one is a scheduled deployment, recognizable by an ID of the form `depl_…`.